A developer at a logistics company maintains an internal IT dashboard. Every Monday someone copies the company's Claude security settings into a spreadsheet by hand, and by midweek nobody knows how stale the sheet is.

The Security posture results endpoint of the Compliance API replaces that routine. It returns an entry for most of an organization's security controls, such as single sign-on or directory sync, and it evaluates them at the time of the request. The word "most" matters, so the dashboard should not label the list as every control that exists.

The top-level `evaluated_at` field, an RFC 3339 time in UTC, gives the moment at which every control was evaluated. One timestamp therefore dates the whole response:

```json
"evaluated_at": "2027-02-09T09:00:02.417305Z"
```

The dashboard can display this value as its "last checked" time.